A hospitality manager left a browser tab open overnight because he feared that closing the Anthropic support chat would make him lose the answer. He could have shut it at any time. Each reply from Anthropic support shows up in the support messenger and is also emailed to the address on the Claude account he was signed in with when he began the conversation. The messenger and the email thread are one conversation, so answering the email from his phone continues the exchange with no need to return to the chat. One detail matters if he has more than one Claude account: the replies go to the email of the account that was signed in when the conversation started, so that is the inbox to check.